**A message appears where a Claude Code dialog was expected**

If `/install-github-app`, the `/mcp` settings list, or an authentication action in the MCP server menu answers with a message and shows no dialog, there is no terminal attached to display one. Attaching a terminal makes these commands behave normally, except on v2.1.208 through v2.1.212. This behavior belongs to Claude Code's background sessions, which have no interactive terminal of their own and can't open interactive dialogs while unattached.